Pricing and restocking happen per variant when the merchant agent from anthropics/commerce-agents deals with a listing that is a family. In the `merchant_agent` package's types, the family has `options` and `variants`, with `option_values` and `variant_of` on the variants. Backend guidance on such listings, and on what to return when the platform cannot supply a figure, is in the repository's `docs/backends.md`. The per-variant rule itself sits in `gates.py` and is called the options hold.